**Two retirement calendars for the same Claude model**

The same Claude model can have one retirement date on the Claude API and another on Google Cloud. This happens because the lifecycle dates for Claude Models on Google Cloud (Google managed) come from Google. A developer running the deprecated Claude Opus 4.1 through Agent Platform should therefore not plan from the Claude API schedule, and should read the current date on Google Cloud's page named Anthropic Claude models on Agent Platform.